**Who decides how much a model thinks**

A caller who wants to set `budget_tokens` for extended thinking uses the thinking type named `enabled`, according to the Claude platform's beta Models API reference. A caller who would rather leave it to the model to choose whether thinking happens at all, and how much of it, uses the type named `adaptive`. Acceptance of either type is reported per model, through the `adaptive` and `enabled` entries of `BetaThinkingTypes`.